**One key, one account: the encryption model of an EFS bucket**

The Terraform setup for Enterprise Frontier Safeguards (EFS) on Claude Platform creates a single KMS key for the whole Amazon S3 bucket. It is a `SYMMETRIC_DEFAULT` key with rotation enabled and a deletion window of 30 days. The owning account's root receives `kms:*`. The S3 service may call `kms:GenerateDataKey` for that account and bucket only, which lets it encrypt inventory reports. The bucket itself is created with `force_destroy = false` and `object_lock_enabled = false`, and it is tagged `anthropic-efs-template-version` with the value `2`.

Because transcripts, review files and retained data share this key, `kms:Decrypt` cannot keep a user within one folder. The S3 permissions must do that. A person who reads transcripts and review files needs, in their own IAM policy, `s3:GetObject` under `transcripts/` and the review folders, `s3:ListBucket` limited to those folders by an `s3:prefix` condition, and `kms:Decrypt` on the key. Give that person no S3 grant on other folders. Writing responses adds `s3:PutObject` on `review-responses/*` and `kms:GenerateDataKey`. Responses must use the bucket's default encryption, since Anthropic cannot read one written under another KMS key.

Narrow policies do not restrain powerful users in the same account. Anyone there who can create IAM roles, or who has wide S3 and KMS rights, can read transcripts, review files and file metadata, delete files and cut off Anthropic's access. Weigh that before sharing the account.

Naming matters too. When you create a reader role, or the role that runs Terraform, leave `anthropic-efs-` out of its name and path. The bucket policy refuses roles with that prefix unless they are pathless roles in this account that carry the bucket's 20-character digest.